Tomás maintains an internal tool that registers trust between outside identity providers and his organization's Anthropic account. The tool currently logs only the HTTP status of a failed call, which leaves the on-call team guessing which failure they hit.

The tool calls Create Federation Rule in the Claude API (`POST /v1/organizations/federation_rules`), which creates a rule binding an external OIDC identity to Anthropic. For this endpoint, the specific error code is found in the response body at `error.details.error_code`. The code listed for it is `sandbox_egress_restricted`, which comes with HTTP status 403. Tomás should parse the body of a failed response and log that nested value alongside the status.

The listed code is not the only way the call can fail. Like any method of the Claude API, Create Federation Rule can also return the general HTTP errors, so the tool should keep logging the status for failures that match no known code.